Dana, a solo financial advisor, asks for prep on tomorrow's client review. One of the background reads reports that it could not reach her planning software, and she wonders who will offer her another way to supply that data.

She is running the pre-meeting skill (`/pre-meeting`) of Anthropic's Claude for Financial Advisors plugin. The skill sends out one `source-extract` subagent per data source, each a helper that reads one system and returns a filled block of fields. A subagent that returns `NOT CONNECTED` is the case covered by the skill's Connector Placeholder Convention.

The subagent will not offer the manual fallback itself, because it is not in the conversation with the advisor. The skill assigns that offer to Claude as the main agent, the one that dispatched the reads and is talking with Dana.